A user who wants to watch a claims investigation fan out across agents can follow it live with `/workflows`. What they see is a Workflow tool call given six arguments: `corpusDb` (the claims database path), `quarter`, `lob` (line of business), `pluginRoot`, `dataRoot` and `outDir` (the run directory). The script it executes is named in `scriptPath`:

```
${CLAUDE_PLUGIN_ROOT}/skills/fraud-detection/workflows/investigate.js
```

This call is how Anthropic's `fraud-detection` skill in anthropics/healthcare runs its investigation.